Before obtaining cobrowse credentials, a developer needs two things in place: a Zoom Workplace account with SDK Universal Credit, and a Video SDK app in Zoom Marketplace. The app is a Video SDK app because cobrowsing ships as a feature of Video SDK rather than as its own product. These are the prerequisites that the Zoom plugin's get-started guide gives for the Zoom Cobrowse SDK.